**Not all tools can be deferred**

Deferring tools so that tool search loads them inline has a limit in the Claude API: one or more tools must remain undeferred. In particular, the tool search tool should never carry the deferral setting. A request that marks each of its tools with `defer_loading: true` fails until that field is taken off at least one of them. The message to look for contains `At least one tool must have defer_loading=false`.